A user who has not yet configured a practice profile can still get a privacy triage from Anthropic's claude-for-legal privacy-legal plugin. Four assumptions stand in for the missing configuration: the risk appetite is middle, the role is lawyer, the jurisdiction is the US with the CCPA and common federal sectoral baselines, and there is no playbook, so general privacy-law principles drive the classification rather than configured commitments. The use-case-triage skill calls this provisional mode, and saying the word "provisional" turns it on.